**Putting the pause back before a delayed result**

In a brewery's fermentation assistant, a `tool_removal` block withdrew the wait tool during a quiet stretch. Now a slow lab reading returns, and the Messages API rejects the request with `must leave the wait tool available after its last message`.

Add the tool back with a `system` message placed at the end of `messages`, after the last `user` message:

```json
{
  "role": "system",
  "content": [
    {
      "type": "tool_addition",
      "tool": { "type": "tool_reference", "name": "wait" }
    }
  ]
}
```

The reference names the wait tool's entry in `tools`, so that entry must still be there. If the app doesn't use a message thread, this `system` message has to stay in `messages` on every later request. If it does use one, include the block in the continue request that delivers the lab reading.